**Q: Where does the Code tab in Claude Desktop keep its stuff on disk? Same place as the terminal version of Claude Code?**

Partly. The Code tab stores data in three places:

* **Transcripts** go in `~/.claude/projects/`, next to transcripts from terminal sessions. On Windows, `~` means `%USERPROFILE%`.
* **The Claude Desktop data folder** holds other data. On macOS that is `~/Library/Application Support/Claude`; Windows has several possible folders, including `%APPDATA%\Claude` and `%LOCALAPPDATA%\Claude-Data`.
* **Worktrees** are usually in `<project-root>/.claude/worktrees/`, or in the folder chosen in the **Worktree location** setting.

Check all three when clearing a computer. Claude Desktop can leave a deleted session's worktree behind, and on Windows it can leave an older copy of its data folder after moving its data.